**Which claim links a refreshed ID token back to the account row I created when the person first signed in with Claude?**

Key your lookup on `sub`. In signing in with Claude, a Beta Service whose endpoints, parameters and behavior can change, the ID token from a refresh carries the same `sub` that your app received at sign-in. You only get that token when the refresh's scopes include `openid`, so a refresh that narrows `scope` and drops `openid` returns no ID token to match.

The `sub` value is pairwise: it's stable for one Claude account within your OAuth app, while every other app, including your own other apps, sees a different value. Store it as an opaque, case-sensitive string of up to 255 ASCII characters, and don't parse it.